Two warnings in the morning's log puzzle Rafael, a systems administrator at a museum. One refusal does not say who was calling, and another came with a 503.

Both come from the authorization log of the Claude Tag gateway sample (anthropics/claude-tag-wif-gateway-sample), which records a reason with each rejection at WARNING level.

- `invalid_token` means the token was missing, malformed, or failed verification. No subject is logged for it, because an unverified token's claims cannot be trusted. The absent caller identity is deliberate.
- `verification_unavailable` means the issuer's key set could not be fetched, so the response was 503. The key set holds the signing keys that the gateway checks token signatures against.

For the first line Rafael looks at what the caller presented, and for the second at the gateway's fetch of the issuer's keys. The token itself appears in neither line.